# Review comments on a shared request builder

A pull request adds Claude Models on Google Cloud (Anthropic managed), which Anthropic operates, as a target for a desktop automation service. The builder applies one set of defaults to every model:

```python
DEFAULTS = {
    "computer_tool": "computer_20251124",
    "beta_flags": ["fast-mode-2026-02-01"],
    "speed": "fast",
    "eager_input_streaming": True,
    "fallbacks": "default",
}
```

**On `computer_tool`.** Computer use is available on this platform, but Claude Fable 5.2, Claude Mythos 5.2, Claude Opus 5.6 and Claude Sonnet 5.6 reject `computer_20251124` here. Switch those four to `computer_toolset_20260801`. For Claude Fable 5.2 and Claude Mythos 5.2 the rejection applies on every platform except Amazon Bedrock. Beyond these cases, the tool versions that this platform accepts are unconfirmed, so add a test.

**On `beta_flags` and `speed`.** For Claude Opus 5.5, fast mode here takes `speed: "fast"` on a plain Messages request with no `fast-mode-2026-02-01` flag, so delete the flag for that model. If the service later uses Managed Agents on this platform, Claude Opus 5.5 is the single model with fast mode there.

**On `eager_input_streaming`.** This field belongs to fine-grained tool streaming, which the platform supports. Make it removable: when the field causes a 400, leave it off.

**On `fallbacks`.** Server-side `fallbacks` is in beta here, and that includes the `"default"` form on Claude Sonnet 5.5. Please add the recovery path. When the API rejects the field, drop it and use the SDK's `BetaRefusalFallbackMiddleware`.